A marketing manager at a subscription service is planning two things at once: a redesigned cancellation flow and a campaign with paid influencers and customer testimonials. She asks what FTC material her lawyer will look at.

The currency watch in the product-legal plugin of Anthropic's claude-for-legal repository, last verified 2026-05-10, has an entry for each. On dark patterns and negative options, it names the FTC "click to cancel" rule and does not state its status; it says the current status must be verified. On the campaign, it notes that the endorsement guides were updated in 2023 and ties them to influencer disclosure, fake reviews and testimonials. So her lawyer first confirms where the "click to cancel" rule stands, then reviews the influencer and testimonial plans against the 2023 guides.